Rather than clicking through dialogs, the developer of a community-garden planner wants a short script that tells Anthropic where a future Google Cloud Storage bucket will live. The Admin API does this for customer-owned storage, part of Enterprise Frontier Safeguards (beta) on Claude Platform. In the Python SDK, the call creates an External Storage, Anthropic's record of the bucket:

```python
client = anthropic.Anthropic()

storage = client.beta.organization.external_storage.create(
    display_name="Claude retention",
    provider_config={
        "type": "gcp",
        "project_number": "123456789012",
        "bucket_name": "acme-claude-retention",
        "region": "us-east5",
    },
)

print(f"id: {storage.id}")
print(f"status: {storage.status.type}")
```

The script should save the `id`, which looks like `estrg_01SDCCSbTxrXDpWc1phhtcfK`, because later steps need it. The response's `type` is `external_storage`, its `status.type` reads `pending_configuration`, and `setup_template_version` is null. No bucket exists in Google Cloud yet; a Terraform file from the Claude Console creates it.